Claude Duet, Anthropic's proactive agent app, was given to small business owners and entrepreneurs through early access. One of those testers, Jess, gets a rundown from it each morning. One day, without being asked, Claude Duet flagged a property showing that was on her calendar for the wrong day. "[This is] exactly the kind of thing I want caught without having to ask," she said.